# Building a Chat Bridge That Respects a Managed Agents Budget

A chat bridge forwards what a person types to a Claude Managed Agents session as `user.message` events. Normally it can forward at any time, because user events are queued server-side and processed in order. A session budget, which caps list cost, adds states that the bridge has to handle.

**1. Keep the conversation attached to its session.** Hitting the cap does not terminate the session. It becomes idle with `stop_reason: budget_reached` and spends no further, so the bridge has no need to create a replacement session.

**2. Hold outgoing messages at the cap.** A `user.message` sent now gets a 400, and so does any event that starts new work. The error names the settle events that remain allowed: `user.tool_confirmation`, `user.tool_result`, `user.custom_tool_result` and `user.interrupt`. Store the person's text locally and tell them that the spending limit was reached.

**3. Offer a budget control instead of a retry button.** Resending events cannot resume the session. A "continue" action must update the session's budget, either to an amount greater than the consumed list cost or to `"budget": null`, which removes it. The paused work resumes by itself once the update is accepted, and the held messages can then be sent.

**4. Keep approval prompts working.** In a multiagent session, one thread may be paused at the cap while another waits for a tool approval or a custom tool result. The session-level `stop_reason` is then `requires_action` instead of `budget_reached`. Show the prompt and send the answer in the ordinary way, because settling the ask causes no model request.